A backend engineer has node.js and npm ready and assumes that is everything needed to score summaries with Anthropic's claude-cookbooks summarization example. A colleague asks whether he has also handled the Python side. He has not, and it matters: the suite runs on the Promptfoo evaluation tool but includes its own custom evaluations, and these need two additional Python dependencies in order to run properly. One command installs both `nltk` and `rouge-score`:

```
pip install nltk rouge-score
```

The custom evaluations are the three scripts `bleu_eval.py`, `rouge_eval.py` and `llm_eval.py`. The evaluation's README tells users to be sure to follow its instructions, and specifically the prerequisites about required packages, so this install belongs before the first run.